A marketplace's trust-and-safety lead had her seller policy converted into automated checks, and weeks later found that one clause had never become a check. Nobody had told her.

The content moderation pipeline in the Claude Cookbook guide "Content policy enforcement with Claude" has Claude compile a prose policy into one JSON document with three top-level keys:

```
{
  "derived_fields": { ... },
  "rules": [ ... ],
  "uncompilable": [ ... ]
}
```

`rules` holds the machine-checkable rules that a model-free engine applies. `derived_fields` holds LLM-judged booleans, the yes/no judgments the compiler needed when no existing field covered a clause. `uncompilable` lists clauses that map to no field and no judgment. Those clauses are surfaced in the output rather than dropped, so the lead can open that list after each compile and see which parts of her policy the rules do not cover.